**Q: Who picks maintainers in MCP? The governance group?**

Not the governance group. In the Model Context Protocol (MCP) project, Lead Maintainers appoint Core Maintainers, and Core Maintainers approve Maintainers. Maintainer selection and succession are listed as out of scope for the MCP Governance Working Group, which does not pick people for these roles. The group can still influence how selection works, because it may recommend improvements to the process. If you think the procedure for choosing maintainers could be better, the group can recommend a change. A decision about a particular person rests with the Lead Maintainers for a Core Maintainer seat and with the Core Maintainers for a Maintainer role.